**Seeing which command was blocked, and where to review it**

A Claude Code user whose call has been blocked can learn from the message itself which command was involved. The message adds that Claude may try again and that the check runs again, and it sends the user to `/permissions` for review. These clearer messages belong to auto mode's blocked calls and were introduced in Claude Code 2.1.314.